The GIS Cloud MCP server, which lets Claude act on a GIS Cloud account, exposes a group of tools for creating and modifying content. As shown on GIS Cloud's Claude marketplace page, they include:

```
create_map
create_layer
create_feature
create_form
create_table
create_table_row
create_bookmark
add_table_columns
bind_form_to_layer
bulk_update_features
```

Seven of these begin with `create_`, while the other three add table columns, bind a form to a layer and update features in bulk. According to the listing, the user approves every write.